The Data Analyst plugin, named `data`, is one of the plugins in Anthropic's GitHub repository anthropics/knowledge-work-plugins. It is designed primarily for Cowork, Anthropic's agentic desktop application, though it also works in Claude Code. Its scope covers SQL queries, data exploration, visualization, dashboards and insight generation. According to the plugin's README, it works with any data warehouse, any SQL dialect and any analytics stack.